**New to this. I have some Markdown notes and a CSV that I want Claude to read. Do they need converting first?**

They don't, because .md and .csv files are already plain text. You have two ways to give them to Claude. The first is to read the file and paste its content into a `text` block of your Messages API request. The second is to upload it through the Claude Files API, stating the content type explicitly as `text/plain`. In Python:

```python
uploaded = client.files.upload(
    file=("notes.md", open("notes.md", "rb"), "text/plain"),
)
```

You then reference `uploaded.id` as the `file_id` in a `document` block, which is the block type for plain text. Uploading suits a file you'll use across many requests, since the content isn't resent each time.